Reading through a Claude Managed Agents session, a developer named Rashid at a travel company has two narrow questions. How many tokens did one particular model request use, as opposed to the whole session? And when a refusal occurs, is there structured data about it that his code can work with?

The beta Managed Agents API has a type for each. `BetaManagedAgentsSpanModelUsage` gives token usage for a single model request. That scope sets it apart from `BetaManagedAgentsSessionUsageSnapshot`, which is a point-in-time snapshot of a session's cumulative usage. `BetaManagedAgentsSessionRefusalStopDetails` gives structured information about a refusal.

Rashid therefore looks to `BetaManagedAgentsSpanModelUsage` when he wants to find which single request was expensive in tokens, and to `BetaManagedAgentsSessionRefusalStopDetails` when his logging needs to record the details of a refusal.